Finding a genuine promo code for a SaaS (software as a service) product and then claiming it is the job that one Claude marketplace plugin says it helps Claude do. Its listing describes the mechanism as a skill paired with a remote MCP (Model Context Protocol) server. The plugin is Dealpuffin, and the skill carries the same name.